**`kubernetes/chart` and the reinstall sequence**

`kubernetes/chart` is the sandbox chart's path in the self-hosted Claude Managed Agents release archive, so a reinstall runs from the top directory of your server's release archive. The first two commands delete the objects that Helm can't update and Helm's history:

```bash
kubectl -n cma delete sandboxtemplates,sandboxwarmpools --all
kubectl -n cma delete secret -l owner=helm,name=cma
helm install cma kubernetes/chart --namespace cma -f cma-values.yaml --wait
kubectl -n cma rollout restart deployment
```

Replace the namespace, Helm release, values files, and `--set` options with the environment's own. The release name also appears in the `name=cma` selector.